**Exercise: one Ruby app, two clouds, one user profile ID**

**Problem.** A Ruby app calls Claude on Amazon Bedrock `bedrock-runtime` with an earlier SDK version, which the Bedrock install commands might supply. It also calls Claude Models on Google Cloud (Google managed). The account and project links are done. How does each route carry an end customer's user profile ID?

**Bedrock route.** With the earlier version, add `user_profile_id` to the body yourself:

```ruby
request_options: {extra_body: {user_profile_id: "uprof_011CZkZCu8hGbp5mYRQgUmz9"}}
```

Alter nothing else in the body, because the SDK derives the URL from `model` and, when streaming, `stream: true`.

**Google route.** Use the latest `Anthropic::VertexClient` and pass the ID in its user profile argument. The client sends the `anthropic-user-profile-id` header, and the ID stays out of the body. That header also serves Claude Platform on AWS, Claude Models on Google Cloud (Anthropic managed) and, once the organization link exists, Microsoft Foundry deployments hosted on Anthropic.

**Extension.** Name the equivalents for a port to another language.

| Language | Earlier `bedrock-runtime` SDK: body option | Google managed client |
|---|---|---|
| Python | `extra_body` | `AnthropicVertex` |
| Go | `option.WithJSONSet()` | `vertex.WithGoogleAuth()` |
| Java | `.putAdditionalBodyProperty()` | `VertexBackend` |
| PHP | `extraBodyParams` | `Anthropic\Vertex\Client` |
| Rust | `.extra_field()` | `vertex::Client` |
| C# | `MessageCreateParams.FromRawUnchecked()` | `AnthropicVertexClient` |

The TypeScript body option is `body`. It and the C# option overwrite the entire body, so a port to either language must pass every request field along with `user_profile_id`.